**Q: My CI job dies with `Error: Workspace not trusted` when it runs `claude ultrareview`. There's nobody there to answer a prompt, so what now?**

Append `--trust-workspace`, available in Claude Code v2.1.309 or later. It trusts the current folder for that run only, without asking, so a script or CI job can run ultrareview (the research-preview cloud code review) on a checkout you haven't trusted.

```bash
claude ultrareview 1234 --trust-workspace
```

The flag takes no value, so a PR number or base branch goes before it. Trust a folder only if you trust its code: once it is trusted, git and Claude Code can run programs named in its git configuration and project settings.